A field inspector heard a coworker describe an administrative area in the Claude for Government web portal and assumed her own login was broken, since she saw only her personal details after signing in. Her login works as intended. A regular Claude for Government user with no administrative role lands in the Account portal immediately after signing in to the web portal, and that is the only part of the web portal such a user sees. The Account portal holds her **Account**, **Usage**, and **Sessions** tabs. Her coworker is an organization owner, and owners land in the organization admin area instead. If the inspector has questions about her access, her organization's owner is the person to ask.